**I've got a huge pile of product reviews to classify with Claude, and honestly I don't care if the answers come back later. Is there a cheaper route than one call at a time?**

There is: the Message Batches API in the Claude API. It processes large batches of messages asynchronously, meaning that you submit the work and the results aren't returned in real time, and it charges 50 percent of the standard API cost. A bulk classification job with nobody waiting on each answer is a good fit for that trade.

Older tutorials may describe it as a beta. It did launch in beta on October 8, 2024, but since December 17, 2024 you can use it with no beta header.